**Code review: is this batch request key OK?**

*Reviewing a pull request that builds a Claude Message Batch with the PHP SDK. One line reads `['customId' => $ticketId, 'params' => $params]`. Approve?*

Request a change. The Claude PHP SDK sends a key spelled `customId` exactly as written, which leaves the request without a `custom_id`. The difference from the correct form is a single letter's case, so it is easy to miss in a diff. The two spellings to use for the ID key are `customID`, with a capital D, and `custom_id`.

```php
// Wrong: the request has no custom_id
['customId' => $ticketId, 'params' => $params]

// Right
['customID' => $ticketId, 'params' => $params]
['custom_id' => $ticketId, 'params' => $params]
```

The ID matters because batch results come back in any order and are matched on `$entry->customID`.